Lena publishes a small marketplace of Claude Code plugins for her open-source community. She wants a schema reference, a version number and a one-line summary at the top of her marketplace file, but she has been deleting those lines before each validation run.

That workaround became unnecessary with Claude Code 2.1.120, released April 28, 2026. From that version, the `claude plugin validate` command accepted three keys at the top level of `marketplace.json`: `$schema`, `version` and `description`. It also accepted `$schema` in `plugin.json`, the file belonging to an individual plugin.

The two lists differ. The release named all three keys for `marketplace.json`, while for `plugin.json` it named `$schema` alone. Lena can confirm her version with `claude --version`, restore the lines, and run `claude plugin validate` on the files as she ships them.